Gardeners using a planting-calendar assistant on the Claude API report a mistake that nobody tested for: it gives northern-hemisphere dates to people in Australia. Meanwhile, a dozen old test questions are passed by every prompt the developer tries, so they no longer tell the candidates apart.

Both symptoms call for keeping the eval, the scored set of cases behind prompt and model choices, as a living suite. Each new failure mode seen in production becomes a case, so the developer adds hemisphere questions with their expected answers. The dozen questions that every prompt passes are saturated items, and those get hardened into tougher versions. A living suite has a third duty too, which is re-calibrating the judge when it drifts. This upkeep is worth doing regardless of what the last audit of the eval found.